Support for an algorithm in token endpoint authentication doesn't mean that ID tokens are signed with it. In signing in with Claude, a Beta Service, authentication at the token endpoint supports twelve algorithms: `PS256`, `PS384`, `PS512`, `RS256`, `RS384`, `RS512`, `ES256`, `ES384`, `ES512`, `ML-DSA-44`, `ML-DSA-65`, and `ML-DSA-87`. ID tokens are signed with `RS256` or `ES256` only, one per app. The long list is `token_endpoint_auth_signing_alg_values_supported` in the discovery document, and the short one is `id_token_signing_alg_values_supported`.